# Solvely.ai in four stages

Anthropic's case study on Solvely.ai traces the company from its founding idea to its future plans. It gives no dates, so the stages below are undated.

**Stage 1: The diagnosis.** Co-founder Richard Zhang held that education has a supply challenge. Even with half of school budgets going to teaching staff, personalized education stayed beyond the reach of most students, above all those balancing family and work with study. He judged LLM (large language model) technology to be the first real opportunity to offer it at scale, and Solvely was founded on that basis.

**Stage 2: The partnership.** In working with Claude, Solvely found that its values aligned with Anthropic's. Co-founder Dr. Nick Yuan explained: "we're not just using a tool, we're collaborating with a team that shares our commitment to making education more accessible and equitable for everyone." He named Anthropic's broader mission as what resonates with Solvely.

**Stage 3: The platform at scale.** At the time of the case study, this medium-sized North American company served 5+ million students in 120+ countries on the Claude Platform. Its Claude-powered companions taught step by step instead of only supplying answers.

**Stage 4: The plan.** Global expansion is tied to two conditions, Claude advancing and Claude becoming more affordable. The eventual goal is a platform free to users everywhere, reflecting Solvely's view that education should be a right, not a privilege.